**We want to shelve a memory store for a few months. I figured I'd archive it and restore it when the project picks up again. Any catch?**

There is a big one: archiving a memory store in Claude Managed Agents (beta) can't be reversed, because no unarchive operation exists. The call is `POST /v1/memory_stores/{memory_store_id}/archive` (ArchiveMemoryStore).

Once archived, the store can't be attached to new sessions and can't be written to. Some operations remain available: API reads, deletes and redaction all still work. You could therefore still read old notes through the API after archiving, but a new session could never use that store again.

For a project that will resume, leave the store unarchived. Archive it only when you are finished attaching it and writing to it.